Anthropic's `lead-triage` skill, part of the Small Business plugin, builds a ranked call list from inbound HubSpot contacts in the `Lead` or `MQL` lifecycle stages. Its approval gates name two stages that are always excluded: Claude is told never to include contacts whose lifecycle stage is `Customer` or `Evangelist` in the lead list.